**Worked example: planning a serverless Zoom App that calls the REST API**

Suppose a team is building a Zoom App on Lambda that reads meetings through Zoom's API. The Zoom Apps security guide in the partner-built Zoom plugin (anthropics/knowledge-work-plugins) settles several design questions.

**Access layer.** The guide lists three. The contextual SDK exposes meeting context, user info and UI controls through `config()` capabilities and is low risk. `X-Zoom-App-Context` gives read-only user identity and meeting info through client secret decryption and is also low risk. The team's calls use the server-side REST API, which covers users, meetings and recordings, relies on OAuth access tokens and is rated medium risk.

**Callback.** OAuth means always checking `state` to block CSRF (cross-site request forgery). The team generates it with `crypto.randomBytes(16).toString('hex')` before redirecting, saves it in the session, and returns HTTP 403 if `req.query.state` differs, before any token exchange.

**Storage.** Serverless Firebase or Lambda apps map to Firestore or DynamoDB, which are persistent and managed. Multi-instance production servers would point to Redis (fast, TTL support, scalable), a simple single-server app to an encrypted session tied to the server process, and a complex app with user accounts to an encrypted database (full control, encrypted at rest).

**Review.** State validation and server-side tokens satisfy two items on the Marketplace security review checklist. Eight remain: OWASP headers on every response, HTTPS with no HTTP endpoints, PKCE (Proof Key for Code Exchange) for OAuth, token refresh because tokens expire in 1 hour, `SameSite=None; Secure` cookies, a Content Security Policy allowing `frame-ancestors zoom.us *.zoom.us`, no sensitive console logging in production, and environment variables for all secrets instead of hardcoded credentials.